**simple_calculation.py in the claude-cookbooks Chief of Staff agent: monthly burn goes first on the command line, then the total runway?**

No, the order is the other way around. The script takes the total runway as its first argument and the monthly burn as its second. The usage given in the CLAUDE.md of the Chief of Staff agent, a Claude Agent SDK example in Anthropic's claude-cookbooks repository, is:

```bash
python scripts/simple_calculation.py <total_runway> <monthly_burn>
```

The same file shows this example call:

```bash
python scripts/simple_calculation.py 10000000 500000
```

In that call, `10000000` fills the `<total_runway>` position and `500000` fills the `<monthly_burn>` position.